**`requires_action` for a call that is already underway**

A `session.status_idle` event with `requires_action` can name a call that the client has already begun, in a Claude Managed Agents (beta) session with async tools. This happens when nothing else runs while the client's tool works:

```text
agent.custom_tool_use      E1, deploy
session.status_idle        requires_action, event_ids: [E1]
```

`E1` is the ID of the call's event. A client that started the tool on the first line can ignore the second. Each call must be run only once.